**Sharing a customized `/recruiting-pipeline` skill**

A customized `/recruiting-pipeline` skill in Claude Cowork carries the team's rubric, its convergence threshold for panel agreement, and the rule that the hiring decision stays with humans. The skill can be shared with teammates. Every hiring manager and recruiter then walks into the interview debrief with the same brief, and the panel uses its time on the open questions instead of re-reading scorecards.